**Can I rename a skill by changing the `name` in SKILL.md and uploading it as a new version through the Claude API?**

No. A Skill's `name` is an immutable kebab-case slug, meaning lowercase words joined by hyphens. It's set when the Skill is created, from the frontmatter `name` in the first upload's SKILL.md (or from the enclosing directory). Every later upload through Create Skill Version, `POST /v1/skills/{skill_id}/versions`, must resolve to that same value. Before posting an update, check that the frontmatter `name`, or the enclosing directory if that's where the name came from, still produces the original slug. The `SkillVersion` object in the response reports the slug in its `name` field.